**Before and after, please: what does fixing an over-nested Agent Skill look like?**

The too-deep version chains its links. `SKILL.md`, the Skill's main instructions file, points to a second file, and the real content sits in a third:

```markdown
# SKILL.md
See [advanced.md](advanced.md)...

# advanced.md
See [details.md](details.md)...

# details.md
Here's the actual information...
```

Claude might only preview a file that it reaches this way and miss part of the content. The fixed version keeps basic usage instructions in `SKILL.md` itself and links each supporting file straight from it:

```markdown
# SKILL.md

**Basic usage**: [instructions in SKILL.md]
**Advanced features**: See [advanced.md](advanced.md)
**API reference**: See [reference.md](reference.md)
**Examples**: See [examples.md](examples.md)
```

Now `advanced.md`, `reference.md` and `examples.md` are each one level from `SKILL.md`.